Estimating the work in a Claude Fable 5.2 upgrade doesn't require touching any files. Claude can report the breakages as a read-only check:

```text
/claude-api list what breaks moving to claude-fable-5-2. Don't edit code.
```

Once the team is ready for the project itself to be changed, a different instruction asks for the migration:

```text
/claude-api migrate this project to claude-fable-5-2
```

The check and the migration both run through the same command, `/claude-api`.